Prompt caching and input trimming are two Claude Platform levers that cut spend without trading away quality, and Anthropic measured their combined effect on Claude Sonnet 5. Input trimming here covers image resizing and tool search. The workload was a 20-issue triage job, which cost $3.36 USD a run with caching off. With both levers on, the same job cost $0.42 USD a run. That is a saving of 88%, or 87.5% when computed from the unrounded means.